# Worked example: finding all-workspaces API keys with the Claude Admin API

An administrator wants to separate the organization's API keys into those tied to one workspace and those that cover all workspaces. The Admin API lists keys at `/v1/organizations/api_keys`. With curl, the `anthropic-version` header belongs on every request, and here the version determines whether the listing can answer the question.

```bash
curl https://api.anthropic.com/v1/organizations/api_keys \
  -H "x-api-key: $ANTHROPIC_API_KEY" \
  -H "anthropic-version: 2026-10-21"
```

`ANTHROPIC_API_KEY` holds an Admin API key (`sk-ant-admin...`).

| Kind of key | `2023-06-01` | `2026-10-21` |
| --- | --- | --- |
| In the Default Workspace | `workspace_id` is `null` | `scope.workspace_id` is the real ID |
| All workspaces | `workspace_id` is `null` | `scope` is `{"type": "organization"}`, with no `workspace_id` |

On `2023-06-01` the two rows look identical, so a null value can't tell them apart. Version `2026-10-21` replaces `workspace_id` with `scope` in list, retrieve and update responses. This Python function classifies one key, parsed from JSON into a dict:

```python
def describe(key: dict) -> str:
    scope = key["scope"]
    if scope.get("type") == "organization":
        return "all workspaces"
    return f"workspace {scope['workspace_id']}"
```

An older script that tests `key.get("workspace_id") is None` goes wrong on the new version. The top-level field has been removed without any error from the API, so the test is true for every key. Newer SDK and CLI releases send `2026-10-21` by default, which means that code built on them faces the same removal.

Filtering needs no edit, because the list endpoint's `workspace_id` filter works as before.